**Which secrets get rotated after a sandbox incident on self-hosted Claude Managed Agents, and does rotation end the matter?**

Rotate everything within the sandbox's reach. The final step of a manual stop is to revoke and replace each credential that the sandbox could read, such as the environment key of a worker that polls for work. Pay attention to the server API key, since code that has it can unpause agents.

Rotation can leave one gap. Event streams that were opened with a leaked key or worker token can stay open until you restart the servers. Before restarting, find out whether each server has a database, because a restart erases a server that has none.